**Q: Lots of generated pages share little habits, like arrows on buttons and dots between bits of metadata. Does the frontend-design skill from anthropics/claude-plugins-official have a name for these?**

It calls them "template chrome", a trait of AI-generated design that the frontend-design skill says appears whatever the subject. The skill lists six details under that name:

- A tracked-out (widely letter-spaced) ALL-CAPS eyebrow label above every heading.
- Meta strings joined with middle dots ('A · B · C').
- Labels built as 'WORD — fragment' with a spaced em dash.
- Tinted near-black (#0B0B0B, #111) standing in for black.
- A monospace face for small data labels.
- A '→' appended to link and button text.

The arrows and dots you noticed are the last and second items.